# Code review: a loop that services Claude Managed Agents custom tools

A developer submitted this Python loop for a Claude Managed Agents session. `stream` is the session's event stream, `handlers` maps tool names to functions, and `send` posts a tool result back.

```python
pending = {}
for ev in stream:
    if ev.type == "agent.custom_tool_use":
        pending[ev.id] = ev
    elif ev.type == "session.status_idle":
        stop = ev.stop_reason
        if stop.type == "end_turn":
            break
        for event_id in stop.event_ids:
            call = pending[event_id]
            send(event_id, handlers[call.name](call.input))
```

The comments compare it with `run_gate_loop` from the Claude Cookbook's MongoDB Atlas fraud-review example.

**Keep the `pending` dict.** On a `requires_action` idle, `stop_reason.event_ids` names the custom-tool-use events that need answers. Storing each event under `ev.id` is how the cookbook resolves those IDs to calls.

**Widen the exit test.** Checking only for `end_turn` misses `retries_exhausted`. Break on any stop reason that is not `requires_action`, add a branch for `session.status_terminated`, and `continue` past idle events that lack a `stop_reason`.

**Track what was answered.** Nothing here remembers earlier replies. The cookbook holds a `responded` set and passes over IDs that are in it or missing from `pending`, which gives every call a single result.

**Handle unknown names.** `handlers[call.name]` raises for an unregistered tool, and the call gets no reply. The cookbook sends `{"error": f"unknown tool {call.name}"}` instead.

The revised idle branch, with `responded = set()` defined before the loop:

```python
stop = getattr(ev, "stop_reason", None)
if stop is None:
    continue
if stop.type != "requires_action":
    break
for event_id in stop.event_ids or []:
    call = pending.get(event_id)
    if event_id in responded or call is None:
        continue
    handler = handlers.get(call.name)
    result = handler(call.input) if handler else {"error": f"unknown tool {call.name}"}
    responded.add(event_id)
    send(event_id, result)
```